# Worked example: a chart mismatch and a 401 on a research preview MCP tunnel

A platform engineer at a Claude Enterprise organization deploys a newer Helm chart over an existing MCP tunnel install named `mcp-tunnel`. Setup fails, so she reads the setup Job's log:

```bash
kubectl -n mcp-tunnel logs job/mcp-tunnel-setup
```

The log shows `init failed`, which the setup component writes on any failure along with the cause. Here the cause is `this release runs chart 2.x, and this is chart 3.x`.

She asks an Owner to open the tunnel's page in claude.ai. The page has no **Connect tokens** section, which identifies the tunnel as one from the research preview. The fix for that state is the procedure for upgrading from research preview.

The chart error itself leaves two options:

| Goal | Chart address | Values |
| --- | --- | --- |
| Move to chart 3 | Has `tunnel` in it | A new `values.yaml`, used in the research preview upgrade |
| Stay on chart 2 | Has `mcp-tunnel` in it, whatever the install's name | `tunnel.connectTokenSecret` left out |

She chooses chart 3 and follows the upgrade with a new `values.yaml`. Setup fails once more, this time with a 401 after `registering certificate`.

A 401 has two possible explanations, and she checks them in order. The first is a forward proxy that removes the `anthropic-beta` header, which is fixed by making the proxy pass it. Her cluster has no forward proxy, so the credential is at fault. Setup returns 401 when the setup token is no longer valid or when another credential, such as a connect token or a Developer API key, takes its place. She finds that she stored a connect token, and she runs setup with a new setup token.